**We ship one codebase to customers on several clouds. Do I need per-platform or per-model feature flags for Claude returning multiple tool calls in a response?**

Not for availability, as long as you use the Messages API. Parallel tool use there has the status Available for all models on each of these platforms:

- Claude API
- Claude Platform on AWS
- Claude Models on Google Cloud (Anthropic managed)
- Claude Models on Google Cloud (Google managed)
- Amazon Bedrock
- Amazon Bedrock (bedrock-runtime)
- Microsoft Foundry

It is on by default, and `disable_parallel_tool_use: true` inside `tool_choice` turns it off. Managed Agents is different: parallel tool use there is in beta and listed only for the first three platforms above.